**Getting a dependable 1-4 rating from a satellite image**

"Provide a fire risk score" is a weak request to pair with a satellite image in the Claude API. Much better assessments come from having Claude locate the residence, analyze tree overhang, assess fire risk, identify defensible space, and only then assign a rating from 1 (Low Risk) to 4 (Severe Risk), with criteria written out for each level. Each of the five items gets a one-sentence summary, and the number comes last. A request laid out in numbered steps this way is a structured prompt.